A `user.interrupt` event, sent by itself, stops a running Managed Agents session on Claude Models on Google Cloud (Anthropic managed). Once the session is `idle`, it can be archived or deleted. Deployments use other controls: pause or archive one to stop it. Revoking an identity's access is no substitute in either case, and a deployment does not re-check its creator's access on each scheduled run.